One administrative choice on Claude Models on Google Cloud (Anthropic managed) can't be undone even by an administrator, and it affects the entire organization: enabling HIPAA readiness. Because the change is permanent, check ahead of time which features are eligible in the feature eligibility table and what the configuration leaves uncovered. Having enabled it in a different Anthropic organization doesn't count here, since HIPAA readiness doesn't carry over between organizations.